**Fewer than two `---` lines means an invalid settings file**

YAML frontmatter in a Claude Code plugin's `.claude/plugin-name.local.md` file sits between an opening `---` and a closing `---`, so a count under 2 shows that the markers are missing. A script can measure this with `MARKER_COUNT=$(grep -c '^---$' "$FILE" 2>/dev/null || echo "0")` and test `[[ $MARKER_COUNT -lt 2 ]]`. If the test is true, it prints "Invalid settings file: missing frontmatter markers" to stderr and runs `exit 1`. The technique comes from the frontmatter structure validation in the plugin-settings parsing guide of the plugin-dev toolkit.